**Decision guide: something must change between two turns**

Suppose an agent on the Claude API needs a different capability or instruction on turn 8 than on turn 7. With preserved thinking (today Claude Fable 5.2, Claude Mythos 5.2, Claude Fable 5.1, Claude Mythos 5.1, Opus 5.5+, Sonnet 5.5+ and Claude Haiku 5.5), the `signature` of every `thinking` block records the `system` prompt, the set of `tools` and the earlier messages. When they no longer match, the reasoning after the edit is dropped or the request fails. Find your situation below.

| Situation | What breaks | What to do |
|---|---|---|
| The user enters plan or read-only mode | Swapping `tools` or `system` in place | Withdraw and re-offer tools with `tool_removal` / `tool_addition`, and send the mode's instructions as an appended message |
| One generic dispatcher tool fronts the callable tools, which the system prompt names | Adding or removing a name edits `system` | Freeze the prompt and append an announcement, such as "You can now call X" |
| `tools` is built from connected MCP servers, plugins, permissions or a feature flag | Request 2 can carry a different set than request 1 | Stop rebuilding the declared array from live state during a conversation |
| A tool description or schema includes a dynamic value | The definition differs between requests | Render it with nothing dynamic |
| A reminder, status line or token count is attached to a user turn for one request | Removing or rebuilding it on the next request rewrites sent history | Replay the turn as it was sent |

The last row is easy to overlook because the added text feels temporary. Once a request has carried it, it belongs to the conversation that later thinking blocks record. The order of entries in `tools` is not compared, so reordering alone is harmless.